Code that runs a tool for Claude often expects input in a particular shape, the one laid out in the tool's JSON schema. A developer using the Messages API who wants the input Claude sends to conform to that schema can switch on the feature built for this purpose, called strict tool use. Enabling it is one of the learning goals of Claude Academy's course "Tool use with the Messages API".